**Who uses Lorikeet?**

Lorikeet, a platform whose AI agents serve customers across voice, chat and email, says in its Claude marketplace plugin listing that its customers include global FinTech companies, HealthTechs, crypto marketplaces and other complex businesses. The listing's wording is: "Our customers include global FinTech, HealthTechs, crypto marketplaces, and other complex businesses." That list fits how Lorikeet describes its platform, as one that complex and regulated businesses use to give their own customers a universal concierge. The customer categories are Lorikeet's claim about itself.